A graduate student connected his Apple silicon Mac to Claude Science and asked Claude to train a small model. Training crawls along on the processor, and a second script written with MLX fails outright.

Both symptoms have one cause. Claude Science code runs in a sandbox, which limits what the code can reach, and by default that sandboxed code can't use an Apple silicon Mac's GPU. The restriction helps protect the Mac. Without GPU access, PyTorch falls back to the CPU and MLX doesn't work.

He can turn the GPU on, but the cost is serious: with it on, code can get out of the sandbox and do anything he can do on that Mac. There is also one case where the choice isn't his. If his admin requires a sandbox for Claude Code, the GPU can't be turned on.